An operations lead, Ingrid, is writing an internal handbook for colleagues who use Claude, and she wants to record today's allowance as a permanent figure that schedules can rely on. That would overstate what is promised. Claude's usage limits, which control how much a person can interact with Claude over a period, can change. Anthropic may adjust them at its discretion to manage capacity and to ensure fair access for all users. It may, for example, limit usage through weekly and monthly caps, or through limits on model and feature usage. Anthropic also doesn't guarantee uninterrupted service. Ingrid's handbook is more accurate if it says that limits may be adjusted and sends colleagues to Settings > Usage in Claude for their current session usage and next weekly reset time.